Suppose a community site gathers user comments and has no requirement to judge each one the moment it arrives. That site can spend less on moderation with Claude by grouping the comments: several go into the same prompt, and the prompt asks Claude to pick out the ones that warrant moderation. The condition matters, since the approach is meant for cases that can do without real-time decisions. This cost-saving strategy for the Claude API is known as moderating messages in batches, or batch processing.